**Sending each model version to a chosen endpoint**

The finance lead at a game studio asks Tomasz, the IT administrator, to break Claude Code costs down by model version. Tomasz has created a separate cloud endpoint for each version, and so far he has been emailing developers a list of long identifiers to paste in by hand.

He can replace the list with Claude Code's `modelOverrides` setting. It lets enterprise administrators route each model version to a specific target for governance, cost allocation, or regional routing. The target depends on the provider:

* Amazon Bedrock: an inference profile ARN
* Google Cloud's Agent Platform: a version name
* Microsoft Foundry: a deployment name

In a settings file, Tomasz writes one entry per version, with the Anthropic model ID, such as `claude-sonnet-4-6`, as the key and the provider's string as the value. Developers then pick the model in `/model`, and Claude Code sends the configured value.